**Q: I see `managed_auth_mode: "sso"` on an MCP settings event, so managed authorization must be switched on for that server, correct?**

Not necessarily. On the Compliance API's `mcp_server_managed_auth_updated` activity, `managed_auth_mode` is recorded whenever enterprise managed authorization (auto-connect) settings exist, whether or not managed authorization is enabled. Check `managed_auth_enabled` to learn if it is on.

The mode tells you who issues the identity assertion presented on members' behalf after the change:

- "claude" (Claude-issued auth): Claude issues it.
- "sso" (IdP-managed auth): your organization's identity provider issues it.

A null `managed_auth_mode` means the MCP server has no managed authorization settings after the change.